Since it never looks at internals, behavior matching needs no adjustment when a team changes the architecture while switching languages. Other parts do shift: work is divided by module or subsystem rather than by file, and the per-construct lookup table of translations gives way to a design document that describes the new architecture. That document is the form the rulebook takes in the Claude Code Migration Kit's guidance for redesign migrations, as opposed to its default structure-preserving ones.